**Adding a tax number to a Claude subscription you already have**

If you skipped the tax number when subscribing to a paid Claude plan, or need to correct it, you can do so once logged in. Your initials or name in the lower left corner open a menu containing "Settings". From Settings > Billing, the "Update" button beside the payment method brings up the payment update form. Type or edit the number there and save; completed invoices will not be revised. The field you are filling in is the Tax or VAT ID.